**How do I get Claude's full, unedited chain of thought out of a Messages API response?**

You can't read the raw thinking. Claude's reasoning is returned in content blocks of type `thinking`, placed before the answer, and the readable part of such a block is one of two things: a summary, or no text at all. The verbatim reasoning is never shown there.

By default the text is empty. For a readable summary, set `display` to `"summarized"` in the request:

```json
{"thinking": {"type": "adaptive", "display": "summarized"}}
```

If you were planning to log or display Claude's word-for-word reasoning, design around the summary, since that is the most text a thinking block will contain.